**The same error for the third time**

Recurring errors, an approach that fails to converge and results that don't fit all signal that a coding agent is stuck, and each is a reason to consult a stronger model. So is the thought of switching to a different approach. The executor model composes no arguments for that consultation, because its task, tool calls and results travel along automatically. Anthropic's suggested timing block for the Claude API's advisor tool (beta, `advisor_20260301`) describes the call this way, as a parameterless `advisor()`.